**Q: Added hosts are moved over and the tool call test passed. What's left for the original install and its CA? This is a certificate option change on a Claude Enterprise MCP tunnel.**

Remove the first install now, unless you already removed it early in the change. Use its own name and directory, not those of the second install. During that removal, an Owner (Owner or Primary Owner) revokes the first install's certificate authority (CA), but only if nothing else uses it. If something else still uses that CA, it stays active, since revoking a CA in use makes requests fail. Afterward, add back any hosts that you removed earlier in the change, with the second install as their first host.